**A query to avoid when choosing the deposit account for `matchApAr`**

To close an ERP invoice or bill against a TRES ledger transaction, the `matchApAr` mutation needs a `depositAccountId`, which refers to a general ledger account in the connected ERP. A wallet-to-asset mapping kept on the TRES side does not supply that id, although such a mapping serves payout workflows. The query holding that mapping is `paymentToInternalAccounts`, and the TRES Finance plugin's `tres-invoice-bill-matching` skill for Claude Code tells Claude to leave it alone when resolving the deposit account.